# Runbook: a bulk load into a Claude Tag Bundle stops at `400`

Use this runbook when a script that adds many repositories or plugins to a Bundle is refused by the Claude Tag API (beta, Claude Enterprise organizations only, header `anthropic-beta: experimental-claude-tag-2026-10-21`). Read `error.details.error_code` and follow the matching step.

**1. `repository_renamed`.** The script's inventory is out of date: one of the entries it adds is the name that a repository had before a rename. Take the name to use from `error.details.current_names`, swap it in, and submit the list again.

**2. `repository_limit_exceeded`.** The message shows which ceiling was crossed. One message says that a list gaining an entry can hold 1000 entries at most, and notes that `owner/*` in `repositories`, the write access list, grants a whole GitHub organization. The other says that the Bundle would have access in too many GitHub accounts, or to too many repositories in one account. Bring the list within the limits before sending it again.

**3. `plugin_limit_exceeded`.** The request adds a plugin and `plugin_ids` has more than 200 distinct IDs:

```text
plugin_ids: must hold at most 200 distinct entries when it adds one
```

Cut the list to 200 IDs or fewer.

**4. `plugin_not_available`.** At least one added ID names no plugin that the organization can add. Compare every ID in `error.details.plugin_ids` with the conditions for adding plugins. Timing can also be the cause: if the script uploaded the plugin just before adding it, wait until the plugin's content scan has finished and then retry.